**I'm reviewing the Trussi AI plugin before our team installs it. What are the exact names of the "get" tools it exposes to Claude?**

The Trussi AI plugin, which connects the Trussi roofing CRM to Claude, lists ten tools that start with `trussi_get`:

```
trussi_get_activity
trussi_get_collections
trussi_get_dashboard
trussi_get_leaderboard
trussi_get_marketing_channels
trussi_get_pipeline
trussi_get_profit_analysis
trussi_get_project
trussi_get_project_worksheets
trussi_get_revenue_trend
```

Their names cover activity, collections, the dashboard, the leaderboard, marketing channels, the pipeline, profit analysis, a project, a project's worksheets and the revenue trend. They appear in the plugin's Claude marketplace listing alongside two other groups, the `trussi_create` tools and the `trussi_list` tools.